**One small ticket in the sprint**

A bike-rental company runs a Claude-powered help bot that replies only from its FAQ and turns down every other request. A new ticket proposes loosening the bot so riders can also have it write an essay or a bit of code. The team assumes nothing else changes, since the product is still "a support bot."

Claude Platform classifies offerings as promptable or non-promptable, and its published examples of each describe typical versions of a product. A real product might work differently, so it is classified by what its end customers (here, the riders) can actually do. Small product decisions can change the answer, and this ticket is one of them. The bot as it stands is non-promptable. Once riders can have it write code or essays, it is promptable, even though its name and its place in the app stay the same.